**Changing persona, constraints or runtime context mid-session**

Partway through a Claude Managed Agents session, your application may want the agent to adopt another persona. It may also have new constraints, or data that it only retrieved while running, such as the user's current timezone. All three are cases of system-level guidance changing mid-session. In this beta feature, the event meant for them is `system.message`, sent to the session like other events and accepted when the agent's primary model supports it.